**Connecting an MCP server that runs in its own process**

Suppose a calculator MCP server lives in a Python module, `calculator_server`, and runs as a process apart from your application. To connect it through the Claude Agent SDK for Python, pick a name for the server, give the program as `"command"`, and list any arguments under `"args"`, a key you can leave out. Marking the dict with `"type": "stdio"` and placing it in `mcp_servers` on `ClaudeAgentOptions` completes the configuration.

```python
from claude_agent_sdk import ClaudeAgentOptions

calculator_config = {"type": "stdio", "command": "python", "args": ["-m", "calculator_server"]}
options = ClaudeAgentOptions(mcp_servers={"calculator": calculator_config})
```